# Who tears down what: server and client duties at the end of a workflow

In Claude Managed Agents (beta), an agent with dynamic workflows can start workflow runs, which the server executes in the background using session threads. Teardown is divided between the two sides.

**Threads belong to the server.** It creates a run's threads and archives them. If a client tries to archive one while the run is open, running or idle, the answer is 400 with `error.details.error_code: "workflow_run_open"`, unless the server has archived that thread already.

**The session belongs to the client, with an order to follow.** Archiving or deleting a session that has an open run is unpredictable. It might succeed, or it might return 400, possibly with the same `"workflow_run_open"` code, whatever the session's status. Seeing `idle` is therefore not enough. Bring the runs to an end first, either by asking the agent to stop them or by waiting for each to finish, and send the request once the session is `idle`. A third request shares the error code and is refused whenever any run is open: an update to the session's `agent`.

**The final record depends on the request.** Suppose the request succeeds with runs still open:

- *Archive.* Each open run ends with `{"type": "stopped"}`. The run's `workflow_run.status_ended`, and the `workflow_run.phase_ended` of any phase that was still open, don't come over the stream. List the session's events to read them.
- *Delete.* No `workflow_run` event reports that the runs ended.

A client that keeps its own table of open runs won't see the closing events on the stream in either case. After an archive it can fill the rows from the event list. After a delete it has to close them itself.